An iOS developer building on Zoom's Meeting SDK may need the app to enter a meeting in either of two roles, as an attendee who joins or as a host who starts it. Both sequences, together with guardrails covering each of them, are written up in an example titled "iOS Join/Start Pattern". That example belongs to the Meeting SDK skill of the Zoom plugin for Claude, found in `partner-built/zoom-plugin` of the anthropics/knowledge-work-plugins repository on GitHub.